**Q: I've used meeting tools that return only short search snippets. My understanding is that the TwinMind connector lets Claude read whole transcripts. Is that correct, and what would Claude do with them?**

That is correct. Through the TwinMind connector, Claude can pull full meeting context by fetching complete summaries and transcripts from TwinMind, the AI meeting memory app that captures and transcribes your meetings. TwinMind's Claude marketplace listing names three uses for that material. Claude can draft follow-ups after a meeting, it can recap the decisions that were made, and it can prepare you for your next call.